Update RBAC Group Default Claude Code Managed Settings is a beta organization endpoint of the Claude API that writes the default Claude Code managed settings. It can set the defaults, replace them, or clear them with `null`. In `rbac_groups` mode, these defaults are what members receive when they belong to no RBAC Group in `rbac_group_order`.

```
POST /v1/organizations/claude_code/managed_settings/rbac_group_default
```